Citations, which pair Claude's claims with supporting passages from supplied documents, are not confined to the first-party Claude API. The Messages API offers them for all models on six other platforms as well: Microsoft Foundry, Claude Platform on AWS, Amazon Bedrock, Amazon Bedrock (bedrock-runtime), Claude Models on Google Cloud (Anthropic managed), and Claude Models on Google Cloud (Google managed). Managed Agents does not offer the feature.